**I want a local copy of our Claude smart report. If I export it, do I lose the ability to click into things?**

You keep it. A smart report on Claude Enterprise downloads as HTML, and the drilldowns stay intact in that file. Drilldowns are the click-through views, such as opening a workstream to see its sessions ranked by cost with their product, date and output type. You can also filter a report by subcategory when you want a narrower view. Sessions that Claude identifies as involving restricted topics are used only for aggregate analysis and have no summaries.